# Two create requests compared: rebuilding a Claude message thread after a fallback answer

On the Claude API, a message thread (beta, header `message-threads-2026-08-12`) can use server-side fallback through the `fallbacks` parameter. When a `fallback_message` entry in `usage.iterations` shows that a fallback model answered, the next request starts a new thread with `"thread": {"type": "create"}`.

Both possible requests share a base: the full conversation, the fallback model's response, your next message, and the `server-side-fallback-2026-07-01` beta header. They differ as follows.

| | Repeat the request | Move to the fallback model |
|---|---|---|
| `model` | Unchanged | The `model` in the `fallback_message` entry |
| `fallbacks` | Unchanged | Left out |
| Other parameters | Unchanged | Values that the fallback model accepts |
| Stored? | Only if the requested model answers | At once |
| Afterward | Another full create request after each fallback answer | The thread stays on the fallback model |

The SDK thread helper takes the first column.

**Risk in the first column.** If the repeated create request falls back, sticky routing starts. For roughly an hour, later create requests for this conversation that include `fallbacks` might be sent directly to the fallback model without a try at the one you asked for. None of those turns is stored, and each answer resets the hour, so you might upload the full conversation on every turn. A request without `thread` that falls back starts the same routing, whereas a continue request never starts it or uses it. It doesn't apply to an organization or workspace that uses zero data retention or customer-managed encryption keys.

**Risk in the second column.** The fallback attempt might have run with settings other than yours, so the API might reject values copied from your first request.